**Q: I filtered the Claude Compliance API remote session list by one employee's user ID, and the Claude Tag sessions she kicked off by mentioning Claude in Slack disappeared. Bug?**

That is expected behavior. On `GET /v1/compliance/apps/sessions/remote` (Claude Enterprise organizations only), the `user_ids[]` filter matches the session's owning user. A remote session is owned by either a user or an agent, and a Claude Tag session started by a Slack mention can be agent-owned. Whenever `user_ids[]` is set, agent-owned sessions are excluded, including agent-owned Claude Tag sessions. To see them, list without that filter.

The filter accepts 1–10 values, and you obtain the IDs from the List organization users endpoint.